**Claude Approvals and Code Review: which to turn off first**

Claude Approvals should be turned off before Code Review when you are turning off both. Approvals is the GitHub check that reports who still has to approve a pull request, and its policy files can name `claude/code_review`, which reads the result of Claude's review. A policy can start billed reviews where Code Review is off, so turning off Code Review first can leave those charges running.